# How to Trim an Overgrown CLAUDE.md in Claude Code

CLAUDE.md is the markdown file at a project's root that Claude Code loads at session start. Anthropic warns that in a shared repository it grows like any unowned config file: each team appends instructions and nothing gets deleted. Every line then loads into every session for every engineer, which consumes tokens and dilutes adherence to the instructions that matter. These steps follow Anthropic's June 2026 advice.

1. **Set a ceiling and an owner.** Keep the file under 200 lines, assign someone to own it, and review changes to it like code.

2. **Recast it as a map.** The file should give an overview of the codebase or serve as an index pointing to other files with more information.

3. **Move team-specific conventions into path-scoped rules.** A rule is a markdown file in `.claude/rules/`. Adding a `paths:` field to its frontmatter makes it load only when Claude reads matching files:

```
---
paths:
  - "src/api/**"
  - "**/*.handler.ts"
---
All API handlers must validate input with Zod before processing.
```

A rule scoped to `src/api/**` stays out of context during a docs-only session.

4. **Move procedures into skills.** Skills are folders of instructions, scripts and resources in `.claude/skills/`, and their full body loads only when invoked.

5. **Rewrite what remains as a prompt.** Anthropic says CLAUDE.md content follows the same rules as any prompt: be explicit, explain the why behind constraints, and show examples.